**The `tool` field of a `tool_addition` block (beta)**

Inside a Claude API system message's `content` array, each `tool_addition` block has a `tool` object whose `type` decides its meaning. With `tool_reference`, it offers an already declared tool by `name`. With `tool_definition`, it defines a new tool under `definition` and needs the `inline-tools-2026-09-15` beta header. Both forms may share one message:

```json
{
  "role": "system",
  "content": [
    {
      "type": "tool_addition",
      "tool": { "type": "tool_reference", "name": "search_tickets" }
    },
    {
      "type": "tool_addition",
      "tool": {
        "type": "tool_definition",
        "definition": {
          "name": "get_weather",
          "description": "Get the current weather in a city.",
          "input_schema": {
            "type": "object",
            "properties": { "city": { "type": "string" } },
            "required": ["city"]
          }
        }
      }
    }
  ]
}
```